Before a customer's bucket goes into use, the customer should expect to keep three things: the bucket, any key of their own, and Anthropic's access to both. The planning matters because of what follows first use. Once a workspace has used the bucket, the business serving that customer with Claude loses the ability to delete the bucket's storage destination in Enterprise Frontier Safeguards (EFS).